A biotech lab's Slack bot announces changes to Claude plugins by comparing timestamps between runs. Twice it stayed silent: once when a scan finished after the bot had looked, and once when a newer version was stored but members were still on the old one.

Both gaps match how `updated_at` behaves in the Plugins API for Claude Enterprise organizations. The field normally signals new content or a new served version, meaning the version members receive. It does not move when only `content_scan`, the scan result, changes, as with a verdict that arrives later. A waiting version moves `updated_at` when it becomes the served version, but not necessarily when it is stored.

The bot should read `content_scan` for every plugin on every run of `GET /v1/organizations/plugins?limit=100`. To notice a waiting version, it should save each plugin's `latest_version_id`, the newest version's ID, and compare it with the value from the last run.